Co-sell plays, ecosystem-qualified prospecting, account briefs, pipeline prioritization and partner outreach are five revenue workflows that can draw on what a company knows about its partners. Feeding partner overlap, co-sell context and ecosystem signals from Crossbeam into those five workflows is the stated job of Crossbeam Skills, a plugin listed in the Claude marketplace for partnership and go-to-market teams.